For optimal performance, provider verification (NPI), diagnosis code validation (ICD-10) and coverage policy search (CMS Coverage) are meant to run as parallel MCP calls during the first subskill of a prior authorization review. A companion rule says each subskill is carried out by reading its actual markdown file instead of working from memory. Both are implementation requirements that the prior-auth-review-skill, in Anthropic's anthropics/healthcare repository, places on Claude.